In a makerspace, a member is writing a Java helper that answers questions about the laser cutter's PDF handbook. His editor offers several packages for each unresolved class, and he is guessing which to pick.

Uploading a PDF from a path to the Claude Files API and pointing a document block at it takes four imports with the Claude Java SDK. Two come from the `models.files` package, one from `models.messages`, and one from Java itself:

```java
import com.anthropic.models.files.FileMetadata;
import com.anthropic.models.files.FileUploadParams;
import com.anthropic.models.messages.DocumentBlockParam;
import java.nio.file.Paths;

FileMetadata meta = client.files().upload(
    FileUploadParams.builder()
        .file(Paths.get("/path/to/doc.pdf"))
        .build());

DocumentBlockParam doc = DocumentBlockParam.builder()
    .fileSource(meta.id())
    .build();
```

`FileUploadParams` describes the upload, `FileMetadata` is its result, `DocumentBlockParam` references the file from a message, and `Paths` supplies the path. No beta header is involved, since the API is out of beta; that usage needs SDK 2.56.0 or later.